# Runbook for Organization Admins: marking EFS customers in the Claude Console

Use this procedure after a customer has passed the eligibility check for Enterprise Frontier Safeguards (EFS). Marking flags the customer's user profile as eligible so that Anthropic can decide on approval. The Console steps are performed by an Organization Admin.

1. **Ask whether the customer buys API access from you.** If so, have the user profile created with the Claude API. The Claude Console can't set `access_type`, which the Java and PHP SDKs call `accessType` and the C# and Go SDKs call `AccessType`.
2. **Open the User profiles page** at `https://platform.claude.com/user-profiles`.
3. **Mark the customer.** For a new profile, follow **Add user profile**. For an existing one, open it and turn on **EFS eligible**.
4. **Check the list version.** **Eligibility list version** starts on the newest version of Anthropic's eligibility list. If your match used an older version, select that one yourself.
5. **Look up the decision.** It usually arrives within seconds, and it can be a refusal. The Console can show **Pending** or **Rejected**, and shows nothing when a customer is approved. To confirm an approval, someone retrieves the profile with `GET /v1/user_profiles/{id}` and reads `programs.efs`.

**Two cautions for later maintenance**

- Never hand a marked profile on to a different customer. The mark applies solely to the customer it was made for.
- Leave the profile as it is. When a change can't be avoided, make at most one in any 30-day period.